Data stewards, analysts and engineers are the three audiences that the Collibra plugin names on its page in the Claude marketplace. The listing says that the same server is built for all three roles alike, and it also calls the server governance-aware. The server in question is Collibra's MCP server, the connection between AI assistants and an organization's enterprise data intelligence platform.